**Run in background**

**Run in background** is an action in the chat panel of the Claude Code VS Code extension. It sits below the entry for a running command or subagent, and it's meant for cases where that work keeps Claude waiting. After you click it, Claude continues its turn, and it's notified once the work finishes. The action isn't always visible. To look at background tasks and subagents afterward, type `/tasks` in the prompt box.